**Fallback credit retry fails only from a sandbox**

*My Claude API retry code runs in a sandbox with limited networking, and the credit token gets refused there. Is the token bad?*

The error points at where the request came from. When code in a sandbox with limited networking sends the retry, the API responds with a 400 `invalid_request_error` that reads:

```text
fallback_credit_token: cannot be redeemed from a sandbox with restricted network access; retry without it
```

Fallback credit is the beta feature that lets you retry a refused request on another model without paying to cache the conversation twice, and its token can't be redeemed from that kind of sandbox. Do what the message says and send the retry with the token left out.